Staff at a train station's lost-property desk photograph every item handed in, and the PNG lands on the desk computer. A developer needs one working Python request that shows Claude the photo and asks what it contains.

A base64 vision request in the Claude API does this. Base64 turns the file's bytes into a text string, which travels in an image block. The user message's `content` is a list with the image block first and the question second:

```python
import base64
import anthropic

client = anthropic.Anthropic()

with open("image.png", "rb") as f:
    image_data = base64.standard_b64encode(f.read()).decode("utf-8")

response = client.messages.create(
    model="claude-opus-5-6",
    max_tokens=16000,
    messages=[{
        "role": "user",
        "content": [
            {"type": "image", "source": {"type": "base64",
                "media_type": "image/png", "data": image_data}},
            {"type": "text", "text": "What's in this image?"}
        ]
    }]
)
```

`response.content` is a list of blocks, so the code checks that `block.type == "text"` before reading `block.text`.